**Content class renames to apply when upgrading Claude API code in Java or C#**

Compile errors on the class that wraps a message's content point to a rename in the SDK majors for API version `2026-10-21`. In Java v3, the methods `ofBlockParams`, `blockParams()`, `isBlockParams()`, `asBlockParams()`, and the visitor method `visitBlockParams` now use `ContentBlockParams` where they had `BlockParams`, or `BetaContentBlockParams` in beta. The class moved too, from nested `MessageParam.Content` to a top-level one. C# v13 retires `MessageParamContent` and `BetaMessageParamContent`. Both languages end up with the same pair of names: `MessageContentParam` and `BetaMessageContentParam`.